Cache read pricing, the charge for input tokens that Claude prompt caching serves from a stored prefix, depends on the model and falls into three tiers relative to base input price:

- 0.025x: Claude Fable 5.2, Claude Mythos 5.2, Claude Fable 5.1 and Claude Mythos 5.1.
- 0.05x: Claude Opus 5.6, Claude Opus 5.5, Claude Sonnet 5.6 and Claude Sonnet 5.5.
- 0.1x, the standard rate: all other models, such as Claude Opus 5 and Claude Haiku 4.5.

No single figure describes a cache read across the whole lineup.